Permission problems in shell commands can be spotted with the regexes `chmod\s+777` and `chown\s+root`, privilege escalation with `sudo\s+` and `su\s+`, and dangerous commands with `mkfs`, `dd\s+if=` and `rm\s+-rf`. A vertical bar merges alternatives into one expression, as the line below does. The writing-hookify-rules skill lists these as common patterns for `bash` event rules in Anthropic's hookify plugin, which trigger on Bash tool commands.

```yaml
pattern: sudo\s+|rm\s+-rf|chmod\s+777
```